Three pairings of likelihood and impact earn a Low rating: medium likelihood with low impact, low likelihood with low impact, and low likelihood with medium impact. Three earn Medium: high likelihood with low impact, medium with medium, and low likelihood with high impact. Two earn High: high likelihood with medium impact, and medium likelihood with high impact. Critical goes to high likelihood with high impact. These nine ratings make up the risk matrix of the risk-assessment skill in Anthropic's Operations plugin.